A report such as "Scanned 212 bank transactions for the month. No duplicate pairs found." can be misleading for a business on Xero. When a bill has been entered twice, both copies remain unpaid documents, and nothing reaches the bank feed until one is paid. The duplicate is in the bills list, still waiting to be paid twice. Anthropic's small-business plugin uses this report as the Bad example for bank-line duplicate scans in the gotchas reference of its month-end-prep skill.